Suppose a team plans to migrate a busy workload from Claude Opus 5.5 to Claude Opus 5.6 on the Claude API. The two models share one set of per-minute rate limits, yet redirecting everything in a single step can still produce 429 errors, because a sudden jump in usage is restricted separately for each model. The team should shift the traffic over gradually. The restriction involved is called a ramp limit.